Dana handles audit requests for a mid-sized architecture firm. Last month the firm ran a staff questionnaire inside Claude, and the managing partner now wants to know whether anyone pulled the answers out as a spreadsheet, and how many answers left with it.

The Compliance API's activity feed answers both questions. When an organization admin downloads an in-app survey's responses as a CSV file, the feed records a `claude_survey_responses_exported` activity. Dana filters on that type:

```
GET /v1/compliance/activities?activity_types[]=claude_survey_responses_exported
```

Each matching record has a `survey_id`, a tagged ID that looks like "srvy_01HX...", so she can tell which survey was exported. Its `response_count` is the number of submitted responses the export included, and `actor` shows who performed the download. A page can hold fewer activities than `limit` while `has_more` is `true`, so she keeps paging until `has_more` is `false`.